A file watcher launched in the background early in a turn will not be running after the turn moves to a new sandbox, since nothing starts it again. Edits to memory stores that were still unsaved at that moment disappear as well. Both losses come from the 1-hour limit of self-hosted Claude Managed Agents on Kubernetes and Docker Compose, which stops a sandbox about an hour in and hands the unfinished turn to a replacement.